**In what form does Claude batch output arrive? I normally turn on streaming and Fast mode everywhere, so I'd like to know if those habits carry over.**

Results from the Message Batches API come back as a single file, and neither habit carries over. There is no stream to read, which makes `stream: true` invalid in a batched request. Fast mode, controlled by the `speed` parameter, tunes the latency of synchronous calls, and that has no bearing on batch processing because batches run asynchronously. Including either parameter returns a validation error. Drop both, poll the batch status, and retrieve the file when processing has ended for all requests.